Changing the `tools` list mid-conversation is an edit to a Claude conversation's history, even when the new tool only reads files. The approach depends on what is already declared. With no non-deferred tool present, relocate the untrusted file's text, strip all earlier `thinking` and `redacted_thinking` blocks, and declare a regular tool in the same request. With at least one non-deferred tool, use beta `mid-conversation-tool-changes-2026-07-01`: append the tool with `defer_loading: true` and announce it through a `tool_addition` block.